**PHP dev here, hi! My agent in Claude Managed Agents has dynamic workflows on, and I want to add a database row as soon as a run exists. What do I listen for?**

Listen for `workflow_run.created` on the session's stream. In Claude Managed Agents (beta), it says that a workflow run was created, and it gives you what the row needs: the run's ID in `workflowRunID` (`workflow_run_id` generally, `workflowRunId` in Java, `WorkflowRunID` in C# and Go), the run's `name` and `description`, and `phases`, the phases declared for the run.

Let the status column start empty. A status event follows the creation event, but after an interrupt it might not, so don't make the insert wait for one.